`cache_read_input_tokens` should dominate regular `input_tokens` once a Claude API loop has warmed up, and `cache_creation_input_tokens` should amount to roughly one turn, not the whole conversation. These usage fields, not code review, verify prompt caching, and they need re-reading after every prompt-assembly change. A different pattern suggests a cache-breaker (a change that stops prefix reuse), with two exceptions: input that is mostly unique per-request payload, which can never cache, and misses that are concurrent-batch artifacts. Neither is a breaker and neither has a fix.